**`upstream.allowed_ips`: default and conflict**

`upstream.allowed_ips` defines the addresses to which the proxy in MCP tunnels on Claude Platform (research preview) may open connections. Entries are IPv4 CIDR ranges or single addresses. When the field is not configured, the RFC1918 private ranges apply. A second field, `upstream.disable_ip_validation`, is `false` by default and turns upstream IP validation off entirely when enabled. The two are mutually exclusive, so a configuration uses one or the other.